**What to monitor in a Zoom Scribe integration**

Five areas of Zoom's Scribe transcription API are flagged as places where changes may appear. On the request side, these are the field names inside `config` and the arrival of storage providers other than `S3`. On the response side, they are the summary and file schemas. Webhook signature header conventions are also on the list, as is support for languages and output formats. The watchpoints come from the Scribe skill, which the partner-built Zoom plugin for Claude includes in the anthropics/knowledge-work-plugins repository.